A developer building on LangChain, crewAI, Microsoft Teams.ai, the OpenAI Agents SDK, the Claude Agent SDK or the Vercel AI SDK can find a guided You.com integration for that framework in one marketplace plugin. The same plugin also guides integration through the direct REST API and through the bash CLI. It is listed in the Claude plugin marketplace on claude.com as You.com Agent Skills.